To keep the conversation history tidy, the developer of a parcel tracking agent copies only the tool call out of each Claude response and throws the rest away before sending the carrier's reply. The discarded parts include blocks of Claude's reasoning.

That filter should be removed. With interleaved thinking, where Claude thinks between tool calls, a response in a Messages API tool loop can hold thinking blocks alongside its `tool_use` block. Each response has to go back whole, thinking blocks included, when the next tool result is returned. In practice, the complete response content becomes the `assistant` message, and the `user` message after it carries the `tool_result` whose `tool_use_id` matches the call. The same applies on every round of the loop.